**Q: A teammate told me I can pull an older revision of a Confluence page from the same endpoint that fetches the page. Is that right?**

Yes, your teammate has it right. In the Confluence Cloud v2 API, `GET /api/v2/pages/{id}` fetches one page, and its `version` parameter takes a number and returns that historical version. The `confluence-api` skill reference in Anthropic's `claude-tag-plugins` repository documents it this way.

```
GET /api/v2/pages/{id}?version=3
```

The endpoint also accepts `get-draft`, which is a boolean, and `body-format`. A set of include flags is available as well, among them `include-labels`, `include-properties`, `include-operations`, `include-likes` and `include-versions`.